**Notification and SessionStart hooks ignore blocking**

Notification and SessionStart are examples of the few Claude Code hook events that ignore blocking entirely. On almost every event, a hook that exits with code 2 raises a blocking error and its standard error goes back to Claude. These two events carry on regardless. They differ in how they treat standard error: SessionStart shows it to the user only, and Notification ignores it.